**Hook says `interrupted`, counters say `completed`. Bug?**

*The totals from my `post-session` hook on Claude Code self-hosted runners never match the session lifecycle counters.*

That's expected. The hook sees `CLAUDE_RUNNER_EXIT_REASON` set to `interrupted` when, for example, the runner released the session to free the slot, the session timed out at startup, the server moved it off the runner, the runner's poll noticed an archive or delete before the process exited, the runner was draining, or the session outlasted `--kill-session-after-min`. The session lifecycle counters classify four of those as `completed`: a release, a startup timeout, a server move, and an archive or delete that the poll noticed first. Self-hosted environments are in public beta on Team and Enterprise plans.